**Q: I found a file called `prompts/BUILD_PLAN_TEMPLATE.md` in Anthropic's long-horizon coding agent demo. What is it for?**

It is a template that Claude reads when helping a user create a new project's `BUILD_PLAN.md`. The file lives in the GitHub repository `anthropics/riv2025-long-horizon-coding-agent-demo`, an autonomous agent system that builds full-stack applications from GitHub issues using AWS Bedrock AgentCore and the Claude Agent SDK. The template's header comment says that each of its sections includes guidance on what to fill in and notes on CI/CD compatibility. The repository was built for the AWS re:Invent 2025 demo and is now archived and no longer maintained, so the template is provided as-is for reference, with no further updates, bug fixes or security patches.